**Computer use in Claude Code on macOS**

Computer use in Claude Code received two new limits on macOS in version 2.1.339 (December 7, 2026). It was changed to require macOS 14 or later. It was also changed to refuse any app that appears on the denied apps list of the Claude desktop app.